`created_at` and `updated_at` are the two timestamp attributes on each entry in `items` of the `anthropic_rbac_groups` data source, which belongs to the Anthropic Terraform provider. Both have the type String and contain an RFC 3339 timestamp. `created_at` gives the time when the RBAC (role-based access control) Group was created, and `updated_at` gives the time when it was last updated.